**Scope of Claude's proposal comparison**

Claude's proposal-comparison workflow applies to any set of competing proposals and is not limited to payroll providers. Software vendors, insurance quotes and contractor bids are all suitable inputs. The reason is that Claude reads unstructured documents, extracts what matters for the decision at hand, and creates a structured comparison. The steps stay the same in each case: upload the documents to the chat and describe the decision criteria.